`ErrorDetails` in the Claude API reference holds the full list of error codes. Each code has an SDK class or constant named after it, but classes for different codes might sit in different namespaces. Searching the SDK's source code for the class name shows where a given class lives. For a narrower view, an SDK method's doc comment lists the class or constant for each code that the method can return.